**Q: Is there an actual measurement of programmatic tool calling versus normal tool calls on a paginated API?**

Yes. The Claude Cookbook "Latency Optimization on the Claude API" (published November 2, 2026) ran one with Claude Opus 5.5 at medium effort. The job was to total a year of Texas insurance payouts from a tool returning 20 rows per page. With direct tool calls, where the model requests every page itself, it took 46.8 seconds and 5,262 output tokens. With programmatic tool calling, where the model writes one script that makes the calls from a code execution container, it took 36.0 seconds and 816 output tokens. That was 10.8 seconds faster, and both answers were correct. Latency changes with service conditions, so those numbers may not replicate from run to run.